Hoping to cut down on empty requests, a developer of a chess-opening trainer sets the wait on his job fetcher to five seconds by passing `block_ms=5000`.

That value is out of range. His fetcher is the Python SDK's mid-level work poller for Claude Managed Agents (beta), which yields work items for a self-hosted environment so that an orchestrator can launch a container for each. `block_ms` accepts 1 to 999, or `None` for non-blocking polling.

The poller takes six arguments:

```python
client.beta.environments.work.poller(
    environment_id=environment_id,
    environment_key=environment_key,
    drain=False,
    block_ms=999,
    reclaim_older_than_ms=2000,
    auto_stop=False,
)
```

`environment_id` and `environment_key` identify and authenticate the environment. `drain` stops the poller once the queue is empty, and `reclaim_older_than_ms` re-claims items leased to a dead worker. `auto_stop` posts a stop signal after the iterator exits; it should be `False` when the launched container owns the stop call.